An invalid response file in Enterprise Frontier Safeguards (beta) produces no message from Anthropic saying that it is invalid. A file with a byte order mark added by Windows PowerShell 5.1, for example, is treated as no response. To catch such a problem, wait a day after writing your findings, then open the Safety Case file, Anthropic's investigation request in your Case bucket. When `status.type` remains `open` at that point, go through the validity rules and write a corrected file in place of the first.